`"oversized_image": "error"` is a setting that an embedded image block can carry in a Claude API request. It is honored by the token counting endpoint, `messages/count_tokens`, as well as by the Messages API. A block with this setting is rejected at count time exactly as the Messages API would reject it, so the two endpoints behave the same way for it.